Six task tools appear on a single Claude marketplace listing for a documentation plugin. Submission is named in `submit_documentation_task`, while `get_task_status`, `list_recent_tasks` and `wait_for_task_update` have names about status, recent tasks and updates. Messages and questions show up in `send_task_message` and `answer_task_question`. Promptless, the plugin meant to keep documentation accurate and up to date from within Claude conversations, is where this group of tools is found.